A poetry workshop site wants Claude to return a refrain that repeats one word twice, so the developer pastes an existing regular expression, `\b(\w+) \1\b`, into the schema for that field.

That expression uses two features that the `pattern` keyword in structured outputs doesn't support. Structured outputs make Claude follow a JSON Schema on the Claude API, and their regex support leaves out:

- Backreferences to groups, such as `\1` and `\2`
- Lookahead and lookbehind assertions, such as `(?=...)` and `(?!...)`
- Word boundaries, `\b` and `\B`
- Complex `{n,m}` quantifiers with large ranges

A simpler pattern built from supported features can require two words separated by a space:

```json
"refrain": { "type": "string", "pattern": "^\\w+ \\w+$" }
```

The site's own code then compares the two words. Tools with `strict: true` share these regex limits, and some rules differ on Claude 5.5 and earlier models.